Some tickets need deeper investigation, specialized product knowledge or advanced troubleshooting beyond the frontline tier. Frontline support (L1) passes such a ticket to senior support or technical support specialists (L2), along with a summary of the ticket, the steps tried so far and context about the customer. This L1 → L2 handoff is one of five paths, the others being L2 → Engineering, L2 → Product, Any → Security and Any → Leadership, set out in the customer-escalation skill of Anthropic's customer-support plugin in the anthropics/knowledge-work-plugins repository.